**Reaching pH 4.46 without a logarithm function**

Asked for the pH at a hydrogen ion concentration of 3.5 × 10^-5 M, the agent used log10(3.5) ≈ 0.544 as a known value, computed -(0.544 - 5) = 4.456 and rounded by hand to 4.46. For a standard deviation it broke the work into plain arithmetic steps, beginning with the mean, and used `**0.5` as a square root:

```
(12 + 15 + 18 + 22 + 25 + 30 + 35) / 7
```

These detours compensated for functions absent from the `calculator` tool in the Claude Cookbook's Python "Tool evaluation" notebook (September 10, 2025), configured with `claude-sonnet-4-6`.